**Getting a managed Python environment for a macOS MCP server**

Running a Python package inside a managed environment is the job that the UV package manager does for MacOS-MCP, the macOS desktop-interaction server in the Claude marketplace. The shell command shown for installation in that listing is:

```
curl -LsSf https://astral.sh/uv/install.sh | sh
```

Anyone who needs more detailed steps is pointed to UV's own documentation, found at https://docs.astral.sh/uv/.